**Q: What should my app's user see when a broken Claude stream can't be recovered at all?**

Offer to send their question again. Two situations lead there with the Messages API. In the first, resuming isn't possible, for example because one word or less arrived before the interruption and there is nothing to continue from. In the second, you did resume, but the new stream didn't finish, meaning its `stop_reason` was something other than `"end_turn"`. One case needs an extra step: when the `stop_reason` is `"refusal"`, Claude declined to respond, and your app should also clear the streamed text from the screen. Keep in mind that resuming from saved text is limited to text replies on Claude 4.6 and later models.